**A file our app depended on is gone from the Claude API. I figured deletions leave no trace, so there's no way to find out what happened, right?**

Deletions do leave a trace. Removing a file with `DELETE /v1/files/{file_id}` causes a `platform_file_deleted` activity to be logged, and the Claude Compliance API returns it from `GET /v1/compliance/activities` as a `PlatformFileDeleted` object. Compare its `file_id`, which is the tagged ID of the deleted file, with the ID your app was using. The same entry has an `actor` field for who made the request and an optional `created_at`.

```
GET /v1/compliance/activities?activity_types[]=platform_file_deleted
```